`ZoomVideoSDKResolution` is the C++ enum for resolution options in the Zoom Video SDK for Windows. The Windows API reference bundled with the partner-built Zoom plugin, kept in the GitHub repository anthropics/knowledge-work-plugins, declares it with five values. They run in ascending order from 90P through 180P, 360P and 720P to 1080P, and each carries the enum's name as a prefix.

```cpp
enum ZoomVideoSDKResolution {
    ZoomVideoSDKResolution_90P,
    ZoomVideoSDKResolution_180P,
    ZoomVideoSDKResolution_360P,
    ZoomVideoSDKResolution_720P,
    ZoomVideoSDKResolution_1080P
};
```